**Q: What goes into the Zoom Meeting SDK signature, and how long does the example token last?**

In the Node.js example from the Zoom plugin's `build-zoom-meeting-sdk-app` skill (anthropics/knowledge-work-plugins), the signature is an HS256 JWT, signed on the server with `ZOOM_SDK_SECRET` through `KJUR.jws.JWS.sign` from the `jsrsasign` library. The payload carries `sdkKey`, `mn` (the meeting number with non-digits stripped), `role` (parsed as an integer), `iat` (the current time minus 30 seconds), and `exp` and `tokenExp`, both two hours after `iat`.

```javascript
const KJUR = require('jsrsasign');

const iat = Math.floor(Date.now() / 1000) - 30;
const exp = iat + 60 * 60 * 2;

const header = { alg: 'HS256', typ: 'JWT' };
const payload = {
  sdkKey: process.env.ZOOM_SDK_KEY,
  mn: String(meetingNumber).replace(/\D/g, ''),
  role: parseInt(role, 10),
  iat, exp, tokenExp: exp
};

const signature = KJUR.jws.JWS.sign('HS256',
  JSON.stringify(header),
  JSON.stringify(payload),
  process.env.ZOOM_SDK_SECRET
);
```